**How to make a Python service report which Anthropic SDK it runs**

Printing one value at startup tells you which release of the Anthropic Python SDK (the `anthropic` package) a process has loaded, and the major number in that value relates to the Claude API version that the process uses.

**Step 1: Print the version before the first request.** The attribute `anthropic.__version__` gives the version in use at runtime.

```python
import anthropic
from anthropic import Anthropic

print(anthropic.__version__)

client = Anthropic()

message = client.messages.create(
    max_tokens=1024,
    messages=[{"role": "user", "content": "Hello, Claude"}],
    model="claude-opus-5-6",
)
```

**Step 2: Compare the output with the release you meant to run.** When an upgrade to the latest version doesn't bring the new features you expected, the likely cause is that the Python environment is still using an older version. The printed value comes from the running process, so run the check in the same environment as the service itself.

**Step 3: Read the major number.** Each Claude API request uses an API version. With the Python SDK, that is whichever API version was current at the release of the installed SDK's major version. The `messages.create` call above names a model, `claude-opus-5-6`, but no API version, and the SDK's major version settles which one applies.

**Step 4: Check against a known pairing.** SDK version 2.0.0 is the first release to use API version `2026-10-21`. If you intended to be on `2026-10-21` and the output shows a version below 2.0.0, the process is running an SDK that predates that API version, and the environment still needs the upgrade.